An outsourced bookkeeper took over one client wallet on Polygon at the start of the year and wants TRES Finance to begin syncing that wallet from then. He gives Claude Code the wallet address.

Under the tres-settings-management skill of the TRES Finance plugin, Claude begins by converting the address into an internal account ID: `internalAccount(identifier: "0x...")` returns an `id`. Next it reads the current sync start date, `minLastSyncedAt`, with `platformSettings(platform: POLYGON, internalAccountId: {id})`. It shows a before/after line such as "Wallet {name} on POLYGON: minLastSyncedAt: 1970-01-01 → 2025-01-01" and asks for approval. Once he confirms, Claude executes:

```graphql
setPlatformSettings(platform: POLYGON, internalAccountId: {id}, minLastSyncedAt: "2025-01-01T00:00:00+00:00")
```

The date here is only an example value. Passing `internalAccountId` limits the change to that wallet; omitting it would apply the setting platform-wide.